Consistent, contextual information about a codebase helps with work under way and with work that comes later, and the financial operations company Ramp produces such documentation automatically. The output is comprehensive and extends across Ramp's codebase, according to Anthropic's customer story, which lists enhanced documentation among the ways Ramp engineers move faster. The documentation is generated by Claude Code.